Cache writes and cache reads on Claude Fable 5.2 sit on opposite sides of its base input price, which is $8 / MTok (per million tokens). Writing a prompt to the 5-minute cache costs $10 / MTok, and writing to the 1-hour cache costs $16 / MTok, both above the base rate. A cache read, at $0.20 / MTok, is far below it.